**We use environment workers rather than tool runners with Claude Managed Agents. Are we on our own for permission handling?**

No. Environment workers act on each custom tool call's permission outcome the same way the tool runners do, provided you're on Python SDK 2.16.0, TypeScript SDK 1.16.0, Go SDK 2.17.0 or a later version. The outcome is the call's `evaluated_permission` value: `allow` calls run, `deny` calls are skipped, and `ask` calls run only after approval.

The worker doesn't make that approval for you. Your application sends the `user.tool_confirmation` event for every call evaluated as `ask`. Older environment workers can run denied calls, so update the SDK before adding a policy to a custom tool. This all applies to the Managed Agents beta.